An event planner named Dana keeps copying details out of her calendar and pasting them into her team's Slack channel so that `@Claude` can draft a schedule. The calendar is already linked to her claude.ai account as a connector, but the admin never set up a connection to it for the channel.

Claude Tag, Anthropic's hosted Slack app, can replace the pasting. In a channel, Claude normally acts with service accounts that an admin provisions, but it can also use the connectors on a person's own claude.ai account. Two conditions apply. Dana has to allow it first, and the connectors serve only her own requests. After she allows it, Claude can use her calendar connector when she is the one asking. A teammate who tags Claude in the same channel doesn't get Dana's connectors.